Spans from the Claude API stopped arriving at Lena's collector, and she wants a first hint before she calls the network team. Her telemetry destination, the Claude API object for a registered OpenTelemetry endpoint, describes its most recent failed delivery in `delivery_health.traces.last_error`.

Example messages are `temporary DNS failure`, `TLS failure`, `timeout`, `connection failure`, `invalid address`, `HTTP error (status 503)` and `redirect (status 301)`.

Lena finds `invalid address`. That one message stands for two different problems, a hostname that doesn't exist and an address that isn't publicly routable, so she has to check both. The message also has firm limits: it never includes the body that her endpoint answered with, a header value, a network address or TLS details. Had it read `HTTP error (status 503)`, she would have the status code but not the response text behind it.